The Claude Console offers a manual alternative to the Rate Limits API for setting workspace rate limits. Open its Rate limits page at `platform.claude.com/spending/rate-limits`, choose the workspace in the **Workspace** dropdown menu, and click **Edit** beside the model whose limits you want to change. The programmatic route for the same job is the API's Set Workspace Rate Limits endpoint, which requires Admin API credentials and suits provisioning automation.